**One of our services parses Claude Models API JSON by hand and another uses the Python SDK. Do we need two field mappings?**

One set of names serves both. A model object carries `id`, `display_name`, `max_input_tokens`, `max_tokens` and `capabilities`. In the raw JSON response those are keys, and in the Python SDK they are attributes with identical spelling.

```python
m = client.models.retrieve("claude-opus-4-8")
m.id                 # "claude-opus-4-8"
m.display_name       # "Claude Opus 4.8"
m.max_input_tokens   # context window
m.max_tokens         # max output tokens
m.capabilities       # typed object, or None
```

What differs is how you read them. The Python SDK fields are typed attributes, so use dot notation there; bracket access raises `TypeError`. The SDK-based service also has to allow for `capabilities` being `None`.